Headers matching the pattern `anthropic-ratelimit-*-limit` state the limits that apply to a Claude API caller, and headers matching `anthropic-ratelimit-*-remaining` state how much quota is left. The asterisk is a wildcard, so each pattern covers a group of header names. Both groups are worth reading when handling a 429 `rate_limit_error`, together with `retry-after`, which gives the seconds to wait before retrying.